Halfway through a provisioning run, Aisha's script stops with an HTTP 400. She is a DevOps contractor for a game studio, working from a spreadsheet of workspaces and service accounts that someone exported last year, and some rows belong to projects that have since been shelved.

Her script calls the Claude API's Add Workspace To Service Account endpoint, `POST /v1/organizations/service_accounts/{service_account_id}/workspaces`, and archived entries are a cause worth checking. If the target workspace is archived, the endpoint returns 400. If the service account itself is archived, it cannot be added to a workspace and the request is rejected.

Aisha goes through the spreadsheet, drops every row whose `workspace_id` points to an archived workspace or whose `service_account_id` points to an archived account, and reruns the script with her `org:admin` OAuth access token.